**Defense Access: number of Approved Users**

Defense Access, one of the access levels in Anthropic's Cyber Verification Program (CVP), has no default limit on the number of Approved Users, the people approved to use the access. This differs from Red Team Access, where the Granted Workspace is limited to twenty-five (25) Approved Users and the customer may request additional seats in writing.